A deadline is close, and the developer of a Claude-powered menu translator for a restaurant group wants to write the scoring code tonight. The executive chef has not opened the list of test dishes yet.

In the Claude API skill's build-eval workflow (`/claude-api build-eval`), this point is a real stop. Work does not proceed past input selection until the app's owner has looked at the inputs and said yes. The chef's sign-off is what makes her trust the final number. Without it the eval, meaning the inputs, runner and grading together, is technically runnable and practically ignored.

A qualified answer does not count as approval. When the chef replies that the list is nearly right but lacks handwritten daily specials, the developer adds them and shows her the set again. The grading method comes next and needs a sign-off of its own.